Claude Design, Anthropic's product for turning ideas into visuals, can import one design system or several. The accepted origins are a GitHub repo, design files, a local codebase, or raw uploads. Once a design system is in place, Claude builds with the real components it contains. Claude also checks its own output against the design system and makes corrections before the user sees the result.